# Reply to a new teammate: will our Terraform run on both clouds?

You asked how much of our configuration for the Anthropic Terraform provider works on both Claude Platform on AWS and Claude Models on Google Cloud (Anthropic managed). Nearly all of it does.

Our Managed Agents resources are on both platforms' lists: agents (`anthropic_beta_agent`), environments (`anthropic_beta_environment`), vaults and vault credentials (`anthropic_beta_vault`, `anthropic_beta_vault_credential`), skills (`anthropic_skill`), and memory stores and memories (`anthropic_beta_memory_store`, `anthropic_beta_memory`). So are `anthropic_workspace`, `anthropic_external_key` and `anthropic_telemetry_destination`. Any data sources that these have come along too. Remember that the `beta_` types call beta APIs.

If we need them later, both clouds also take `anthropic_beta_skill`, `anthropic_beta_workspace`, `anthropic_beta_telemetry_destination` and `anthropic_compliance_settings`. The `anthropic_models` data source is shared as well.

Search the code for three names, because only Google Cloud lists them:

- the `anthropic_beta_deployment` resource
- the `anthropic_rate_limits` data source
- the `anthropic_workspace_rate_limits` data source

Nothing else separates the two lists, so keep those three out of the AWS configuration.

The provider block needs attention on either cloud. Our Claude API block requires `organization_id`, but on these two platforms `workspace_id` takes its place and names the workspace that the provider acts in. Make sure that workspace exists before your first `terraform plan`. Don't count on `workspace_id` to fence in the credentials, either. Their reach is decided by the cloud's IAM, so that is where to tighten access.